**Is it true Orange planned to use Claude for more than manga, like anime?**

Yes. Anthropic's case study of the manga startup Orange says the company planned to extend its use of Claude past manga to anime and other forms of entertainment. That plan fits Orange's broader aim, as the case study describes it, of using AI to break down language barriers in entertainment. The company also planned to make manga accessible to readers globally while ensuring that creators are properly compensated. These were stated as plans; the results reported for Orange concern English translations of digital manga.